**Q: A connector entry shows as connected, yet it's marked off for my chat. How is the alts-brief skill in Claude for Financial Advisors supposed to interpret that?**

A: When `ListConnectors` returns entries, the alts-brief skill tells Claude to read the `enabledInChat` field rather than `connected`. An entry with `connected: true` and `enabledInChat: false` means the connector is authenticated but switched off for the current chat. In that case Claude is instructed to tell the advisor that they can enable it there, rather than report the platform as unconnected. The skill also covers a gap in the data: a missing or `null` value for `connected` means the status is unknown, and it is not to be read as disconnected.